Billing country matters for one newly listed Claude feature: according to Anthropic's pricing page, it determines whether Claude Duet is available. Plan matters as well. Free users do not get the feature, while subscribers to Pro, Max, Ultra or Team do. For Enterprise customers, whether self-serve or sales-assisted, Claude Duet has the status "Private beta".